**Q: How does an MCP server get the client to show the user a proper form?**

It uses form mode of elicitation. Elicitation is the Model Context Protocol (MCP) feature that lets a server request information from the user during an interaction, and it supports two modes: form mode and URL mode.

In form mode, the server asks the client to collect structured data from the user. The request includes a schema, and the client uses that schema for two jobs: building the input form and validating the response. A travel server might describe fields for booking confirmation, seat preference and room type, and the client turns those into controls for the user to fill in. URL mode works differently, because the server provides a URL for the user to open.